**Q: I've been opening my customer interviews with "would you use something like this?" Anything wrong with that?**

Anthropic's Founder's Playbook names that exact question as a rookie founder mistake, since it is a generic, open-ended question about the future. It recommends querying the relevant past instead, as in "tell me about the last time you dealt with this problem." The aim is to uncover what people actually do as opposed to what they think they would do. The guide says Claude can help build the interview framework with the right questions in the right order, flag drafts that are leading, too broad, or likely to generate noise, and design follow-ups that probe deflections or drill into vague answers to important questions.